A developer who wants a Claude Managed Agents workflow run (a background run of many agents in phases) to cost less, finish sooner or produce better results may be tempted to start editing right away. The recommended order puts inspection first and changes second. The thing to inspect is the workflow that the agent wrote under the dynamic workflows feature.